Fatima's company buys all of its model access through AWS, and her team wants to run agents there from Python rather than set up another platform. She had been sketching a home-grown agent service because she assumed Anthropic's managed option was out of reach on that platform.

Claude Managed Agents on Amazon Bedrock fits her case. Version 2.16.0 (2026-12-01) of the Anthropic Python SDK added support for it, so she sets that version as the minimum in her project's dependencies and prototypes on Managed Agents instead of building the service herself. The same release added the `storage_not_ready` error code. Fatima's team keeps a list of the codes that its error handling recognizes, and she adds `storage_not_ready` to it during the upgrade.